The Compliance API's Activity Feed lets Enterprise plans audit activity on artifacts, the interactive pages that Claude Code publishes to claude.ai. Querying it shows who published, shared, or deleted an artifact. To narrow the results, filter by activity type. The relevant types appear when `activity_types` is expanded in the Activity Feed reference, and they are the names that contain `artifact`.